**We have a working Go integration built on `MessageNewParams`. What has to change before we can use compaction or context editing with Claude?**

Both features are in beta, so that code moves to the beta surface of the Anthropic Go SDK. Three things change:

- The method becomes `client.Beta.Messages.New` instead of `client.Messages.New`.
- The request struct becomes `anthropic.BetaMessageNewParams`, where you set the `ContextManagement` field.
- The history becomes `[]anthropic.BetaMessageParam` instead of `[]anthropic.MessageParam`.

The request also lists the matching beta in `Betas`. Compaction takes `compact-2026-01-12`, while the edits that clear tool uses or thinking take `context-management-2025-06-27`.

Check your history-building code too. The SDK has no `NewBetaAssistantMessage`, so Claude's reply goes back into the beta history through `.ToParam()`:

```go
resp, err := client.Beta.Messages.New(ctx, params)
if err != nil {
    log.Fatal(err)
}
params.Messages = append(params.Messages, resp.ToParam())
```